For a flight-status tracker, Claude navigates airline websites and reads off delays. Wanting the tool definitions cached, the developer put the caching marker into the settings of one individual page action, reasoning that it was the last one listed.

That location doesn't work. With the Claude API's browser use toolset, `cache_control` isn't accepted inside a member's `configs` entry, because the toolset's members load together as a single definition. The marker, which sets a prompt caching breakpoint, goes on the browser use toolset entry in the `tools` array:

```json
"cache_control": { "type": "ephemeral" }
```

The breakpoint then takes effect after the toolset's definition, and the cached prefix runs from the first tool up to that point. The fix is to delete the field from `configs` and add it to the toolset entry. Separately, the presence or absence of screenshots affects the messages cache.